A paralegal named Ingrid wants Claude to sort requests in #legal-help, but she worries that whatever she tells it will hold only for her own conversations. Her fallback plan was to have every requester paste the same instructions at the top of each post.

Claude Tag, Claude in Slack, makes that unnecessary. When Ingrid begins her setup message with `@Claude remember for this channel:` and then describes the triage role, the phrase "remember for this channel" saves the role to channel memory. A role stored there applies to everyone's threads in the channel, not just the sender's.

One habit is still needed from her colleagues. The triage role acts when someone tags Claude on a request, so Ingrid should tell requesters to include `@Claude` when they post. She can pin that convention in the channel or add it to the channel topic.